A finance analyst at a logistics company has been asked how the organization's use of Claude changed over time. A single total won't settle it, because she wants to see usage period by period.

In the Claude API's beta organization Usage Report, the endpoint for this is Get Messages Usage Report. It returns a report of the organization's Messages API usage, aggregated into time buckets, meaning that usage is grouped by period of time. She calls it with a GET request:

```
GET /v1/organizations/usage_report/messages
```

One label deserves her attention before she builds anything on it. The API reference marks this endpoint as [Legacy], describing it as "[Legacy] Get a report of your organization's Messages API usage, aggregated into time buckets."